At a logistics software company, Gareth has spent months on a brand guide and has it configured in his team's local settings. Before trusting an automated check on a new brochure, he wants to know what it will look at.

With brand guidelines configured, the `brand-review` skill in Anthropic's Marketing plugin (knowledge-work-plugins repository) evaluates content on four dimensions. Voice and Tone asks whether the writing matches the defined voice attributes. Terminology and Language covers preferred terms, terms to avoid and product names. Messaging Pillars tests alignment with the brand's key themes or value propositions. Style Guide Compliance covers grammar, punctuation and formatting rules. These four apply only when guidelines exist; without them the skill runs a generic review of clarity, consistency and professionalism instead. Gareth starts the check by running `/brand-review` with the brochure.